**What to clean out of my saved history before rebuilding a thread**

*After a `thread_not_found`, can I post my local transcript back unchanged?*

Edit it first. For message threads (Claude API beta), remove `cache_control` breakpoints from earlier messages. If you place message breakpoints yourself, keep one on the last block so that the request stays within the limit of 4. Leave out any response that stopped with `schema_enforcement_failed`. Then send a create request with `system` and, if you use them, `tools`. In Python, with the cleaned transcript in `history`:

```python
replay = client.beta.messages.create(
    model="claude-opus-5-6",
    max_tokens=1024,
    system="You are a support agent for Acme. Keep replies short.",
    messages=history,  # full conversation, including the new messages
    thread={"type": "create"},
    betas=["message-threads-2026-08-12"],
)
```

The next turn continues from the new response, with `replay.id` as `previous_message_id`.